`roles/claude.admin` is one of three predefined Google Cloud IAM roles for Claude Models on Google Cloud (Anthropic managed). Among those three, it alone permits calls to the usage endpoints, the cost endpoints, and the Safety Cases API (beta). The other two predefined roles don't allow any of those calls, so they can't stand in for the admin role on such work.